**Every Zoom Events report hangs off an event ID, right? I'm writing one helper that builds all the report URLs.**

Not quite. Six of the seven Reports operations in the Zoom Events API start with `/zoom_events/events/{eventId}/reports/`, but the VOD (video on-demand) channel registration report is scoped to a hub. It takes a hub ID and a channel ID, with no event ID in the path:

```
GET /zoom_events/hubs/{hubId}/vod_channels/{channelId}/reports/registrations
```

Your helper will need a second pattern for that one. Watch the operation ID too: the Events reference in the Zoom plugin for Claude spells it `VodChannelReigistration`, with "Reigistration" rather than "Registration", so a search for the usual spelling will miss it.